From first setup to final shutdown, a puzzle-magazine publisher's developer is scripting the life of a workspace whose data location the team configures itself. Which steps need more than an API key?

Requests about External Storage change where data is stored, so they are Admin API sensitive actions, sent by default with an `org:admin` access token. Under `/v1/organizations`:

- `POST /external_storage`, `POST /external_storage/{external_storage_id}` and `POST /external_storage/{external_storage_id}/activate` create, change or activate External Storage.
- `POST /workspaces` or `POST /workspaces/{workspace_id}` with `inference_data_privacy` sets a workspace's External Storage or human review.
- `POST /workspaces/{workspace_id}/archive` is sensitive when the workspace has External Storage attached.

An admin can allow API keys to perform sensitive actions. Even then, a Console Admin API key cannot set a workspace's External Storage or human review, because it does not belong to a user or service account.